**Following one thread's events in a Managed Agents session**

To read the events of one thread rather than those at session level, the Claude Managed Agents beta Sessions API offers paths that include `{thread_id}`. A list comes from `GET /v1/sessions/{session_id}/threads/{thread_id}/events`, and a stream comes from `GET /v1/sessions/{session_id}/threads/{thread_id}/stream`. For comparison, streaming at session level goes through `/v1/sessions/{session_id}/events/stream` instead. The two thread-level operations are named List Session Thread Events and Stream Session Thread Events.